**Adjusting thresholds and gene patterns for single-cell QC**

Gene name patterns for a different species are set with `--mt-pattern`, `--ribo-pattern` and `--hb-pattern`. A hard cutoff on mitochondrial percentage uses `--mt-threshold`, while the MAD outlier thresholds for counts, genes and mitochondrial percentage use `--mad-counts`, `--mad-genes` and `--mad-mt`. Gene filtering is tuned with `--min-cells`, results are redirected with `--output-dir`, and `--help` reveals the defaults currently in effect. All of these flags belong to `qc_analysis.py` in single-cell-rna-qc, a Bio-Research plugin skill in Anthropic's anthropics/knowledge-work-plugins repository.